**My older agent has `multiagent.type` set to `coordinator`. Has that stopped working, and what would switching get me?**

It still works. The Claude Managed Agents API (beta) accepts `coordinator` as well as `multiagent_20261001`. The two overlap: under either type, the agent can hand tasks to subagents from a list you supply and can consult an advisor model for guidance. A `coordinator` agent lacks two abilities. It can't start workflow runs, which are programs the agent writes to run many agents in the background and combine their results, and it can't define subagents on its own. Move to `multiagent_20261001` if you need either one. Amazon Bedrock is an exception: only `coordinator` is accepted there, and advisor models are unavailable.